**Q: Can one Claude Workload Identity Federation issuer have both a key URL and pasted keys, so one backs up the other?**

No. When you register a federation issuer, `jwks.type` picks a single way for Anthropic to get the public keys that verify the issuer's JWT signatures, and each type's companion fields are mutually exclusive. The choices are:

- `discovery`, the default, for an identity provider with a standard OIDC discovery document on the public internet.
- `explicit_url`, for when discovery is missing or internal-only but the JWKS (the published key set) is publicly reachable.
- `inline`, where you supply the keys yourself and Anthropic makes no outbound request.

The `url` field belongs to `explicit_url` and `keys` belongs to `inline`, so you choose one of them.